**Removing everything Claude Tag stored for one Slack workspace**

Two routes clear a workspace's Claude-side data. One is uninstalling the Claude app from the workspace in Slack, which on Enterprise Grid can leave data undeleted. The other is an Owner disconnecting the workspace or the Grid in Claude's admin settings; pairing that workspace to the same organization again within minutes can cancel the deletion, and bundles and direct-message routines stay. The path starts at `claude.ai/admin-settings/claude-tag`, continues through **Claude's access**, the **Channels** tab, and the **Slack** row, and ends at **Connected workspaces** on the **Slack** page.